**`client.Beta.Bedrock` in the Anthropic Go SDK**

`client.Beta.Bedrock` is a beta namespace of the Anthropic Go SDK (anthropic-sdk-go). It groups the `Agents`, `Sessions` and `MemoryStores` resources. Two prefixes recur in its signatures. Params types, the structs passed into a method, start with `anthropic.BetaBedrock`. Most response types start with `anthropic.BetaManagedAgentsBedrock`, though not all of them do: deleting a session, for instance, returns `anthropic.BetaManagedAgentsDeletedSession`.

```go
// params:   anthropic.BetaBedrockAgentNewParams
// response: *anthropic.BetaManagedAgentsBedrockAgent
agent, err := client.Beta.Bedrock.Agents.New(ctx, params)
```